Olu runs a lab-informatics team whose agent has somewhere to store notes, yet he has no say over when it writes or what it leaves for tomorrow's session.

With the Claude API's memory tool, which gives an agent persistent files under `/memories`, the task prompt can direct that. The Claude Cookbook's combined demo (March 20, 2026) tells its research agent to work in two batches, record a note after each batch before moving on, and save a comparative summary for later sessions. The relevant lines of the prompt read:

```text
Work in two batches, recording a note after each batch before moving on.
...
Save a comparative summary to /memories so future sessions can build on it.
```

In that run the agent created `batch1_notes.md`, `batch2_notes.md` and `comparative_summary.md` in `/memories`. Olu can write similar checkpoints into his own prompt, naming the batches and what should be saved.